Idempotency is one of the eight best practices in the action-creator skill of the email-agent demo, found in Anthropic's claude-agent-sdk-demos repository. The skill states it as: "Design handlers to be safely re-runnable when possible." A handler is the exported function in an action template that carries out an email operation when the user clicks the action's button in chat. The words "when possible" make this a goal for handler design and not an unconditional requirement.